**Q: Our support agent should gain browser control only after the customer asks for a hands-on fix. Can I inject Anthropic's browser use tool's definition at that point in the chat?**

Not as a definition, at least during the beta. Under the `inline-tools-2026-09-15` header, the Claude Messages API lets a `tool_definition` in a `role: "system"` message carry custom tools and Anthropic-defined client or server tools. The browser use and computer use tools are excluded: defining either in a message returns a 400 error that says so.

You can still time its arrival. Declare the tool in `tools` with `defer_loading: true`, which keeps it withheld, and when the customer asks, append a system message with a `tool_addition` block whose `tool` is `{"type": "tool_reference", "name": "..."}`, using the declared name. The same header covers adding by reference. Use a model that supports mid-conversation system messages, such as `claude-opus-5-6`.